**Two HTTP checks on the dependency list after upgrading**

After a Claude API project's code has been moved from 0.x to 1.x of the `anthropic` Python SDK, two questions settle its HTTP dependencies. Does any file now import the SDK's new HTTP library directly? If so, the project declares `httpx2>=2.0`. Is `httpx-aiohttp` still listed or installed? It gets dropped, and `pip uninstall httpx-aiohttp` clears it out of the environment.

```text
httpx2>=2.0    # add only if project code imports httpx2
```